A fragmented ecosystem, technical decisions that were unclear or inconsistent, falling community trust and participation, and contributions too numerous to manage effectively were the risks that the Model Context Protocol (MCP) project was said to face without formal governance. The informal process of that time was judged short on scalability, on accountability for disputes and contentious issues, on pathways for contributors to influence the project, and on transparency about decisions. These arguments formed the motivation of SEP-932, the Specification Enhancement Proposal on MCP governance created on 2025-07-08.